Persistent memory in Claude Managed Agents, a public beta feature, nests in three levels beneath the workspace. The workspace holds collections of documents, each collection holds text files, and each file accumulates a snapshot per change. From the top down, these are the memory store with IDs like `memstore_...`, the memory with IDs like `mem_...`, and the memory version with IDs like `memver_...`. The prefix of an ID shows which level it refers to.